Where state law prohibits arbitration or indemnification, those provisions will not apply to a public school, district, or charter school that sets up Claude for Teachers, and that entity's own state law governs the terms. These adjustments for public entities come from a document such organizations accept in addition to the K-12 terms: the US K-12 Public Sector Addendum. It has no effect on how student data is handled, and teachers on individual accounts aren't covered by it.